**Q: My TypeScript Agent SDK app drops old `Read` results from the context, and now edits fail with `File has not been read yet`. Fix?**

Call `seedReadState(path, mtime)` on the `Query` object (TypeScript SDK v0.2.83 or later). It marks the file as already read, so a later Edit doesn't hit that error.

`mtime` is the file's modification time at the moment of the earlier read, in whole milliseconds since the epoch:

```typescript
// stat holds the file's stats, captured at the time of the earlier read
await q.seedReadState("src/app.ts", Math.floor(stat.mtimeMs));
```

Claude Code skips the mark if the file on disk changed after that time. The promise resolves in both cases, so resolution doesn't confirm that the file was marked.